A migration at Spotify once meant sending every team a description or tutorial and asking each to carry out the change by hand for all of its components. To get away from that, the company looked for ways to mutate the whole code base, spread over thousands of repositories. According to Niklas Gustavsson, speaking on Office Hours with Boris Cherny, the infrastructure Spotify built for this purpose is called fleet management.